**Interactive connectors: direct opening and pinning**

The update to Claude's interactive connectors, which lets a connected tool open in full inside Claude where its connector supports that, also added two ways to reach tools. Users can open a connected tool directly, without writing a prompt. They can also pin the tools they use most, and pinned tools go in the sidebar and the + menu.